# Worked Example: Identifying Four TRES Finance Exports by Their Columns

An accountant has four TRES Finance Excel exports with unhelpful file names. The report catalog in the tres-report-advisor skill (TRES Finance plugin for Claude Code) records tabs and column counts, which is enough to tell them apart.

**File A** has 57 columns in raw_data, including Balance ID, Wallet Name/Address, Asset Name/Symbol, Platform, Open/Close Running, Historical and Reversed Balances (T/$), Inflow/Outflow/Fees (T/$), Realized Gains ($), Unrealized Gains ($), Slippage (T/$), Check columns, Has Price? and Unit Prices, where (T/$) marks token and dollar values. This is Ledger Reconciliation.

**File B** is close in width, at 58 raw_data columns, but has 2 tabs, the other being Chart of Accounts Summary. Its headers include TX Hash, Date, Classification, Debit Account, Credit Account, Debit Amount, Credit Amount, Configuration Status, Missing Account Flag, Fiat Value and ERP Document Type. It is ERP Pre-Sync (`PRE_SYNC_JOURNAL`, ERP Reports).

**File C** has one raw_data tab with 9 columns: Asset Class, Asset Name, Asset Symbol, Asset Address, Platform, Price, Currency, Price Source and Datetime. That identifies Asset Fiat Values (`DAILY_ASSET_PRICING`, Reference Reports). The file covers a single 24-hour period hour by hour, so if the accountant needs three days of prices, more exports must be generated.

**File D** has one raw_data tab with 11 columns, such as Wallet Name, Wallet Address, Platform(s), Status, Type, Total Fiat Value ($), Added Date, Tags and Is Active. This is Organization Wallets (`INTERNAL_ACCOUNTS`, Reference Reports), which the catalog treats as the single source of truth for the wallet inventory and which shows when each wallet was added to TRES.